**Q: How is QBI treated in the tax-season-organizer quarterly estimate?**

The worked example leaves it out of the calculation but tells the user so. In the tax-season-organizer skill of Anthropic's Small Business plugin, the QBI (qualified business income) deduction appears only in the assumptions list that the user is meant to review with an accountant:

```
- QBI deduction (up to 20%): not applied — could reduce federal tax significantly
```

As a result, the example's federal income tax estimate of USD 29,033 for its fictional sole proprietor reflects no QBI deduction. The example gives the deduction's size as up to 20% and warns that it could reduce federal tax significantly.